**I'm new to all this and my app hasn't shipped yet. I keep hearing I should "do evals" and think about which model to use. Which lessons on Claude Academy are meant for someone at my stage?**

Look at the "Before launch" part of the Claude Academy course "Introduction to evals" (eval is short for evaluation). It has three lessons, listed in this order:

1. "When to use what model"
2. "Build a minimum viable eval"
3. "Iterate the prompt before you upgrade the model"

The first title matches your question about choosing a model, and the second matches your need for a first eval. "Before launch" is the opening part of the course, ahead of "After launch" and "Quiz and next steps".